**Reply to a security lead: who at Anthropic can see our Claude Platform traffic?**

Hi Tomás,

You asked three things about our workspace on Claude Platform, which uses Anthropic-managed storage.

*Does a person look at it?* Automated safety monitoring checks traffic for patterns of misuse spanning many requests. What happens to its findings depends on Anthropic Human Review. While that is on, a small, specialized Anthropic team can review them. Enterprise Frontier Safeguards (EFS, in beta) works differently: Anthropic Human Review is always off there, and reviewing the findings falls to the customer's own team.

*Can we switch it off without EFS?* Possibly. Look in the Claude Console for **Who reviews flagged cases?**. If the setting is shown, **My organization** turns Human Review off and **Anthropic** turns it on. A change can need up to 2 hours to apply, so don't treat the moment you click as the moment it holds.

*How would we learn that Anthropic personnel accessed our data?* Through Access Transparency, which records such access and exposes it through the Compliance API. Two limits matter. It records only what Access Transparency covers, and on Claude Platform it keeps no record for data in customer-owned storage, meaning a bucket in your own cloud account. That second limit would become relevant if we moved to EFS, which requires such a bucket.

It isn't a live feed either. After Access Transparency turns on, recording begins within 2 hours. Separately, each event reaches the Activity Feed within 2 business days of the access it describes. An access made this morning may therefore be absent from today's feed.

Best,
Ilse